**Hiding a feature during a rollout without losing work**

A school district's IT lead runs Claude Desktop as a third-party (3P) deployment, on the district's own provider setup. He wants new staff to see a simpler app until training is finished, but the pilot teachers have already built projects, and he does not want to destroy them.

The 3P setting `projectsEnabled` does this. Claude Desktop v4.4212.0 (2026-10-29) added it. Setting `projectsEnabled` to `false` hides projects in Chat and Cowork. The projects are not deleted, and they come back when the setting is turned on again. The IT lead sets it to `false` for the training weeks, tells the pilot teachers that their projects are hidden and not gone, and turns the setting back on once the sessions are over.